A build engineer named Tomás asked his agent to rename a configuration key across a repository, disliked the result, and rolled the files back. Most of them returned to normal, but three YAML files kept the new key. The session log showed that the agent had changed those three with `sed -i`.

This is expected with file checkpointing in the Claude Agent SDK, the feature that backs up files before the Write, Edit, or NotebookEdit tools change them. Calling `rewindFiles()` in TypeScript doesn't undo what `sed -i` or any other Bash command did to a file. There is one exception: if a tool such as Write or Edit had modified that same file in the main conversation, the rewind covers it.

Tomás's three YAML files had been touched only by the shell command, so the rewind left them alone and he has to revert them another way.